**A Claude API key may survive a failed revocation**

An API key might still work even after someone tried to revoke it, if the attempt came back with an HTTP status in the 5xx range. In that case the same request should be repeated rather than treated as finished. This retry rule belongs to the Claude API's Revoke API Key endpoint, `POST /v1/organizations/api_keys/{api_key_id}/revoke`, whose effect on a key is permanent and irreversible.